Two experiences are possible for a chat app built on Claude through Amazon Bedrock. In "submit and wait," the user sends a message and sees nothing until the entire answer exists. In "submit and watch the response appear," text shows up progressively and the app feels much more responsive and engaging. Developers who want the second experience should stream the reply rather than wait for it in full, and on Amazon Bedrock that means calling `converse_stream`.